Decades of parish registers, transcribed into text, sit in a genealogy startup's database. The founder wants a model that can read a large batch in one request and write a long family history, instead of stitching together summaries of small chunks.

Claude Fable 5 (`claude-fable-5`) fits. Anthropic launched it on June 9, 2026, and described it then as its most capable model open to all customers. It launched with a 1M token context window by default, 128k max output tokens, and always-on adaptive thinking. Claude Mythos 5 (`claude-mythos-5`) launched the same day with those same three properties, but it was for Project Glasswing participants, so a startup outside that project sets `model` to `claude-fable-5`.

One condition came with the launch: Claude Fable 5 required 30-day data retention and was not available under zero data retention.